**Worked example: checking an overnight Claude Code job**

Priya's team has a job that runs Claude Code headless, meaning nobody interacts with the session while it works. Last night's task was to rename a helper function in `orders.py` and update `test_orders.py` to match.

**Before the run.** The team kept the job in auto mode and decided against bypass permissions. For an unattended run at work, auto mode is the right choice because its classifier still reviews most actions for danger. The classifier only flags dangerous actions, though, and says nothing about whether the rename was done correctly. That part falls to Priya.

**First, the run's own outputs.** A headless run is verified by its JSON result and its exit code, so she inspects both.

**Next, the changes.** She skips Claude's summary for now and starts with the diff. In Claude Code she runs:

```
/code-review
```

The command walks the changes and flags issues. Then she reads the changes herself:

```
git diff
```

**Reading order.** The plan named two files, so she reads `orders.py` and `test_orders.py` first and finds the rename applied as intended. Only then does she scan for changes outside the plan. The diff shows a third file, `invoices.py`, with one edited line. It turns out to be a call to the renamed helper, which is a legitimate edit, and she accepts it after reading it. Had the line been unrelated to the task, this second pass is where she would have caught it.